A video-encoding company already owns a rack of machines and wants its agent's tasks to run there. The backend developer has begun sketching her own worker process and wonders whether the SDK ships one.

It does. For self-hosted environments in Claude Managed Agents (beta), the worker class is `EnvironmentWorker`. The import path depends on the language:

- Python: `anthropic.lib.environments`
- TypeScript: `@anthropic-ai/sdk/helpers/beta/environments`
- Go: `anthropic-sdk-go/v2/lib/environments`

```python
from anthropic.lib.environments import EnvironmentWorker
```

She can also get one from her client object. `client.beta.environments.work.worker(...)` is a factory, and what it returns is that same `EnvironmentWorker` class, not a second kind of worker. The factory sits beside three other client methods for self-hosted work: `environments.work.poller`, `environments.work.stats` and `environments.work.stop`.